**Does the constraint attribute sit on the class or on each field?**

*Beginner with PHP attributes here. I'm sketching a profile class for Claude structured outputs and don't know where the `#[...]` line belongs.*

It goes on the field. In the Claude PHP SDK, `#[Constrained]` is written directly before the typed public property that it constrains. The surrounding class implements the `StructuredOutputModel` interface and uses `StructuredOutputModelTrait`:

```php
use Anthropic\Lib\Attributes\Constrained;
use Anthropic\Lib\Concerns\StructuredOutputModelTrait;
use Anthropic\Lib\Contracts\StructuredOutputModel;

class Profile implements StructuredOutputModel
{
    use StructuredOutputModelTrait;

    #[Constrained(format: 'email')]
    public string $email;
}
```

In this class, the `string` declaration gives the field its JSON Schema type, and the attribute adds the `email` format on top. When a second property needs constraints, place another `#[Constrained]` line right before that property. Since `$email` is non-nullable, it becomes a required field.